**Q: If I start a `/loop` in Claude Code and then shut down my laptop for the night, it'll keep running, won't it?**

It won't. According to the Claude Code team's June 30, 2026 loops article, `/loop` runs on your computer, so it stops if you turn the computer off. The command re-runs a prompt on an interval, as in the team's example:

```
/loop 5m check my PR, address review comments, and fix failing CI
```

Here `5m` is the interval and the rest is the prompt that gets re-run. To stop depending on your own machine, you can move the loop to the cloud by creating a routine with `/schedule`.